# On-call runbook: failures from a Python chat service on the thread helper

This service uses the message thread helper in Python `anthropic` 2.2.0 or later. Message threads are a beta Messages API feature: the server keeps the conversation briefly, and the helper sends only new messages. A *replay* means sending the full conversation in a new create request.

First check how the helper was created:

```python
thread = client.beta.messages.thread(
    model="claude-opus-5-6",
    max_tokens=16000,
    unsupported_request_behavior="continue_unthreaded",
)
```

**Alert: `thread_unsupported_request` in application logs.** The last argument above is probably missing. By default the helper hands this error to your code. With `continue_unthreaded`, it sends the turn without `thread` and stays unthreaded afterward.

**Alert: `thread_fingerprint_mismatch`.** This 400 also reaches application code by default. A fixed field such as `model` or `tool_choice` changed between requests, and the error names it. Changing such a field requires a new thread.

**Alert: one conversation uploads everything on every turn.** Two explanations fit. Without `continue_unthreaded`, a conversation that the API can't store is replayed in full each time. With the setting, the helper recognizes such a conversation when the continue request right after a replay returns `thread_not_found` again, and it stops sending `thread` from that turn on.

**Alert: a streamed reply broke off.** Nothing retries it automatically. Re-send the interrupted turn by calling `send` with no messages:

```python
reply = thread.send()
```

**Review item: handlers that exit a stream early.** Each streamed turn has to be read to its end or closed, because that is what leaves the thread free for the next turn.